**After a failed pre-deployment check: what to do next**

Say the trust and key results appear for a server certificate that you issued, but a route's hostname is absent and there is no wildcard for your tunnel domain. That certificate isn't ready for your Claude Enterprise MCP tunnel. Review both certificates, `ca.crt` and `tls.crt`, against the certificate requirements, then issue another server certificate. The same response applies whichever result is absent, because the server certificate check passes only with trust, hostnames and key all present.